**How your span, the SDK span and the Claude API span fit together**

*Conceptual question from someone who has used OpenTelemetry for years but is new to Claude: what makes a Claude API span end up in my trace, and what hierarchy should I expect in TypeScript?*

The connection comes from where you make the call. Invoke the Anthropic TypeScript SDK (`@anthropic-ai/sdk`) from inside one of your own spans, and you get three levels: your span on the outside, the SDK span within it, and the API span within the SDK span.

Two global registrations support this. A context manager, set with `context.setGlobalContextManager(new AsyncLocalStorageContextManager())`, lets SDK spans nest under yours. A propagator, set with `propagation.setGlobalPropagator(...)`, is what the SDK uses to send the `traceparent` and `baggage` headers. To open the outer span, use `tracer.startActiveSpan`.